**How to rename and retag a Managed Agents session on Amazon Bedrock**

These steps use the beta Update Session endpoint for Claude Managed Agents on Amazon Bedrock, `POST /anthropic/v1/sessions/{session_id}`. Its optional body fields are `agent`, `budget`, `metadata` and `title`.

1. Put the session's unique identifier in `SESSION_ID`, and set `AWS_REGION` and your AWS credential variables.

2. Send a request signed with AWS SigV4. This one sets the title:

```bash
curl https://bedrock.$AWS_REGION.amazonaws.com/anthropic/v1/sessions/$SESSION_ID \
    -H 'Content-Type: application/json' \
    -H 'anthropic-version: 2026-10-21' \
    -H 'anthropic-beta: managed-agents-2026-04-01' \
    --aws-sigv4 "aws:amz:$AWS_REGION:bedrock" \
    --user "$AWS_ACCESS_KEY_ID:$AWS_SECRET_ACCESS_KEY" \
    -H "x-amz-security-token: $AWS_SESSION_TOKEN" \
    -d '{
          "title": "Claim 2291"
        }'
```

3. To edit metadata, send only the keys that should change. A string value adds the key or overwrites it, and a null value deletes it. The body below sets `stage` and removes `foo`:

```json
{"metadata": {"stage": "review", "foo": null}}
```

If the metadata should stay exactly as it is, leave the `metadata` field out, as step 2 does.

4. To empty the metadata, list every existing key with a null value. Avoid `{"metadata": null}`, because it clears nothing. The service either ignores that null or rejects the request with a 400 error, in which case none of the request is saved.

5. Read the response. It is a `BetaManagedAgentsBedrockSession` object, and its `title` and `metadata` fields show the values on the session.